Dmitri looks after the computers and accounts at a veterinary clinic group on a Claude Team plan. He wants staff to enter Claude with their Microsoft logins, but his Microsoft directory has no entry for Claude yet.

The first step of single sign-on (SSO) setup with Microsoft Entra ID is adding Claude as an enterprise application, Microsoft's term for any integrated app. Holding the Global Administrator or Application Administrator role in Entra, Dmitri does the following:

1. In the Entra Admin Center, he opens **Enterprise applications → New application**.
2. He searches the gallery for "Claude" and selects it if it is available.
3. If it isn't, he chooses **Create your own application** and names it "Claude".
4. He selects **Integrate any other application you don't find in the gallery** and clicks "Create".

SAML configuration then happens inside that new application.